Launching a Zoom Video SDK React Native app from a shell with `react-native run-android` calls for preparing the Android environment first. The partner-built Zoom plugin in Anthropic's knowledge-work-plugins repository names three items for this in its setup guide: `platform-tools` is included in `PATH`, and the variables `ANDROID_HOME` and `ANDROID_SDK_ROOT` are exported or set.